The allowed list in the Claude Managed Agents (beta) branding guidelines has three entries, each tied to a situation:

- "Claude Agent" is preferred for dropdown menus.
- "Claude" may be used within a menu that is already labeled "Agents".
- "{YourAgentName} Powered by Claude" is for partners that have an existing agent name, which replaces the placeholder.

Partners use these forms when they choose to reference Claude in a product that integrates Claude Managed Agents. Referring to Claude at all remains optional.